The treasurer of a youth soccer club has a fillable PDF application for a field permit. It has many blanks, and she would like to work through them in a conversation with Claude.

Filling forms is one of the listed uses of Nutrient PDF Editor, a plugin in the Claude marketplace. Two of its 16 tools are for PDF forms:

- read_form_fields
- update_form_field_values

A form field is a fillable spot in a PDF. The first tool reads a document's form fields, and the second updates the values in them, which together match her need to see the blanks and complete them. According to the plugin's marketplace listing, each edit saves straight back to the file on her machine. She gets both tools by selecting "Add to Claude" on the Nutrient PDF Editor page.